Priya runs IT for a logistics company on Claude Enterprise. One morning she wants to cut off a dispatcher's logins for a moment, but she does not want to take him off the company's account.

Anthropic's Claude changelog announced a way to do this on Nov 5, 2026. A new Admin API endpoint, released in beta, lets a Claude Enterprise organization sign one of its members out of Claude with a single API call. The member is not removed from the organization, so Priya's dispatcher keeps his place.

She sends one request naming his user ID, with the beta header `admin-user-sign-out-2026-10-08`:

```
POST /v1/organizations/users/{user_id}/sign_out
```

That call ends his sign-in sessions and trusted devices on every browser and device. He can sign in again right away afterward.